A chemistry flashcard maker on Claude Haiku 4.5 ends each request with a few words in Claude's voice so that every card begins alike. The developer also enabled extended thinking for hard reactions, yet no thinking ever appears and no error explains it.

```json
{"role": "assistant", "content": "Front:"}
```

Ending a request with an `assistant` message like this is called prefill, and it never runs together with thinking. On models before Claude 4.6, such as Claude Haiku 4.5 and Claude Opus 4.5, the Claude API serves the prefilled request with thinking off. Claude 4.6 and later models and Claude Mythos Preview reject prefill outright.

To get reasoning back, remove the final `assistant` message. If the cards can be JSON, `output_config.format` works with thinking, and the text block then holds only the JSON.